**Notebook: reading back what the API resolved**

These cells use the Python SDK with Claude Managed Agents (beta, header `managed-agents-2026-04-01`). `client` is the SDK client and `vault` is an existing vault, the container for one user's credentials.

**Cell 1: store a Notion key and print its locations**

```python
env_credential = client.beta.vaults.credentials.create(
    vault_id=vault.id,
    display_name="Notion API key for sandbox",
    auth={
        "type": "environment_variable",
        "secret_name": "NOTION_API_KEY",
        "secret_value": "ntn_your-secret-here",
        "networking": {
            "type": "limited",
            "allowed_hosts": ["api.notion.com"],
        },
        "injection_location": {"header": True},
    },
)
if env_credential.auth.type == "environment_variable":
    location = env_credential.auth.injection_location
    print(f"header: {location.header}, body: {location.body}")
```

Output: `header: True, body: False`

`injection_location` chooses which parts of an outbound request receive the real secret in place of the sandbox's placeholder. The request named only `header`, yet both fields come back, because responses always report the resolved pair.

**Observation on the secret.** The string `ntn_your-secret-here` is only a sample, and nothing checked it. Credentials are stored as provided, and validation waits until session runtime. At that point an invalid value appears as an emitted authentication or downstream error while the session carries on.

**Thought experiment: three updates to `injection_location`, applied in order**

1. `{"header": false}` fails with a 400. `body` is already off, and a credential needs at least one enabled location.
2. `{"body": true}` succeeds and both locations are on, because an update alters only the fields it contains.
3. `{"body": false}` succeeds, returning the credential to header-only with `header` unchanged.

Had the first payload been sent right after the second, it would have been accepted and produced a body-only credential.